**Passing along a follow-up while tools are running**

While an agent sorts a photo library, the user adds, "skip the screenshots folder." Cancelling the run and starting over would waste finished work.

In an agentic loop on the Claude Messages API, where Claude calls tools and the application returns results, place a mid-conversation system message directly after the `user` message holding the `tool_result` blocks and before Claude's next turn. On supported models such as Claude Opus 5.6, it relays the typed text without restarting the turn:

```json
[
  { "role": "user", "content": "Sort my photos into albums." },
  {
    "role": "assistant",
    "content": [{ "type": "tool_use", "id": "toolu_01", "name": "scan_library", "input": {} }]
  },
  {
    "role": "user",
    "content": [
      { "type": "tool_result", "tool_use_id": "toolu_01", "content": "4,210 photos found" }
    ]
  },
  {
    "role": "system",
    "content": "The user sent the following message while you were working: skip the screenshots folder."
  }
]
```

Claude Sonnet 5.5 and Claude Haiku 5.5 are exceptions. They might treat that message as untrusted and ignore it, so append the user's words as a `text` block after the last `tool_result` in the same `user` message.